**Lookup or allowlist for sensitive tool values?**

*My Claude API agent has a risky tool that pays vendors. Right now Claude fills in the payee. What are my options?*

There are two, and both keep the value anchored in your own records. The tool can take an ID, and your code looks up the payee from it. Alternatively, your code can check the value Claude supplied against a list that your application keeps. The same applies to an address or a URL used by a risky step.

What to avoid is using such a value straight from Claude's call, since tool output can carry injected instructions that try to redirect Claude. One limit remains: tool output can still change which listed value Claude uses and when, so keep treating it as untrusted.